Priya runs a reporting agent built on the Claude Agent SDK in Python. She added a new folder of instructions for building spreadsheets, confirmed the file is on disk, and still watches Claude ignore it on every spreadsheet request.

Her instructions are an Agent Skill, a `SKILL.md` file that Claude invokes when it is relevant. The first thing to check when a discovered skill goes unused is the `skills` option passed to `query()`. Passing a list of names allows only those skills, so any skill missing from the list is off limits to Claude. Priya's configuration named two skills, and her new one, `spreadsheet-report`, wasn't among them. Adding it solves the problem:

```python
options = ClaudeAgentOptions(skills=["pdf", "docx", "spreadsheet-report"])
```

If she omitted the option entirely, discovered skills would be enabled by default.